**Side by side: turn 40 of an agent loop, with and without a message thread**

Picture a data-cleaning agent on claude-opus-5-6 that has finished 39 turns through the Claude Messages API and is about to send the 40th. A message thread (beta, header `message-threads-2026-08-12`) is a copy of the conversation that the server keeps for a short time. The table shows what a live thread changes on that turn.

| | No thread | Live thread |
| --- | --- | --- |
| Messages uploaded | The whole conversation | Only those added since response 39 |
| `system` and `tools` | Sent again | Left out; kept from the create request |
| Validation and tokenization | Repeated for everything | Mostly limited to the new turn |
| What the model reads | The whole conversation | The whole conversation |
| What comes back | A message | The same kind of message |

The threaded request points back to its history with one field:

```json
"thread": {"type": "continue", "previous_message_id": "<id of response 39>"}
```

Turn 41 names the `id` of response 40, and so on. The value moves forward with every response.

The last two rows explain why the agent loses no context. Before calling the model, the API reassembles the full conversation from the stored thread plus the new messages. Code that parses responses keeps working, since the reply is the usual message.

The first three rows explain the gain. Requests shrink, and time to first token stays lower and more even while the history lengthens, which matters most in long agent loops like this one.

One caution about names: Claude Managed Agents has session threads, which are a different feature. Everything here concerns the `thread` parameter of a Messages API request.